**I'm wary of AI summaries I can't check. If Claude Tag tells me what customers are unhappy about, or posts a metrics chart, can I see what it's based on?**

Yes, in both cases. When an admin has connected your CRM and support tools to a customer or feedback channel, Claude Tag pulls from account notes, support tickets, and feedback channels at once, and it shows the messages and accounts behind every claim it makes.

For metrics, the requirement is a data warehouse connected to the channel. Claude writes the query, runs it, and posts the chart together with the SQL right in the thread, so anyone in the channel can read the query that produced the numbers.